A pull request at a greeting-card printer adds a cleanup job, and line 12 of its config file holds a long string that begins `sk-ant-api01-`. The author points out that the repository is private.

That string is a Compliance Access Key, a credential for Claude's Compliance API, and it needs the same handling as a production database credential. It goes in a secrets manager, never in source control or in the configuration of a SIEM (security monitoring) forwarder.

The scopes explain why. With `read:compliance_user_data`, the key reads every chat, file, project and session transcript in each organization it covers, including content the primary owner has never seen. With `delete:compliance_user_data`, it can permanently delete chats, files, projects and code artifacts. Console Admin API keys (`sk-ant-admin01-...`) get identical treatment.